**Q: What's the one rule for changing anything in a long-running agent without Claude losing its earlier reasoning?**

Treat the conversation as append-only. Whatever you've already sent to the Claude API stays exactly as it was. A new instruction, tool change, or piece of context goes at the end of the conversation and remains there on every later request.

The rule matters on models with preserved thinking, where Claude keeps its earlier thinking across requests; Claude Fable 5.2, Claude Opus 5.6 and Claude Haiku 5.5 are examples. Editing the system prompt, the tools, or an earlier message can invalidate the thinking that comes after the edit. The request then fails the prefix check, and the API can reject it with a 400 error.